An attribute error stopped Rafael's loop halfway through a stream. He builds tools for a small game studio and wanted to record what his agent tried to put into files, and where, but he had assumed that every message and block carried the same fields.

The Claude Cookbook chief of staff notebook (September 2025) shows a guarded pattern for capturing Write tool calls from a Claude Agent SDK (Python) message stream. It iterates over `msg.content`, checks `block.type == "tool_use"` and `block.name == "Write"`, and confirms that `block.input` is a dict. Only then does it read `block.input["content"]` for the text and `block.input["file_path"]` for the destination. Each attribute access is preceded by `hasattr`. Here `agent` is a `ClaudeSDKClient` that has already received a query:

```python
write_tool_content, write_tool_paths = [], []

async for msg in agent.receive_response():
    if hasattr(msg, "content"):
        for block in msg.content:
            if hasattr(block, "type") and block.type == "tool_use":
                if hasattr(block, "name") and block.name == "Write":
                    if hasattr(block, "input") and isinstance(block.input, dict):
                        if "content" in block.input:
                            write_tool_content.append(block.input["content"])
                        if "file_path" in block.input:
                            write_tool_paths.append(block.input["file_path"])
```